**Troubleshooting the Contextual Retrieval notebook's baseline**

The entries below concern the Python code in the Claude Cookbook's Contextual Retrieval guide (September 2024), where a class called `VectorDB` stores Voyage AI embeddings of text chunks and searches them.

**`ValueError: No data loaded in the vector database.`** The `search(query, k=20)` method raises this when the object holds no embeddings to score with `np.dot`. Call `load_data(dataset)` first; afterwards `search` returns the top k chunks as dictionaries of `metadata` and `similarity`.

**"Vector database is already loaded. Skipping data loading."** Nothing is wrong. The object already has embeddings and metadata in memory, so `load_data` returns early.

**"Loading vector database from disk." after the dataset changed.** Whenever `./data/{name}/vector_db.pkl` exists, `load_data` reads that file and does not embed the dataset passed in. The behavior exists so that embeddings are paid for once. To index new chunks, construct the database under a name that has no saved file yet, so the method goes on to embed and save.

**Unsure which key each client uses.** There are two clients with separate keys:

```python
client = anthropic.Anthropic(api_key=os.getenv("ANTHROPIC_API_KEY"))

# inside VectorDB.__init__(self, name: str, api_key=None)
if api_key is None:
    api_key = os.getenv("VOYAGE_API_KEY")
self.client = voyageai.Client(api_key=api_key)
```

Claude is reached through the Anthropic Python SDK client, which reads `ANTHROPIC_API_KEY` by default even when the `api_key` argument is dropped. Embeddings go through the Voyage AI client, which uses the key handed to `VectorDB` or, failing that, the `VOYAGE_API_KEY` environment variable. Check that the variable belonging to the client in question is set.